**What can come back from the code execution tool**

After Claude uses the code execution tool through the beta Claude Messages API, a client should expect any of three things. Two are results: the ordinary `code_execution_result` and the `encrypted_code_execution_result`. The third is an error:

```json
{"type": "code_execution_tool_result_error", "error_code": "execution_time_exceeded"}
```

The other codes allowed there are `too_many_requests`, `unavailable` and `invalid_tool_input`. All three shapes occupy the `content` field of one wrapper block, which also has a `tool_use_id`, and that wrapper is `code_execution_tool_result`.